"Could it hand work to a helper we never built?" asks the operations lead at a vineyard, looking over a new harvest-planning agent whose delegation options were left untouched.

On the `multiagent_20261001` type in Claude Managed Agents (beta), the answer is yes. Two settings are enabled by default: `subagents`, and `inline_agents` inside it. With both on, the agent can delegate to agents that it defines itself, such as a helper for comparing weather notes across blocks. Each delegated piece runs in its own thread with a fresh context window.

If the vineyard is comfortable with that, nothing has to change. To stop it while keeping a roster, the list of agents built in advance, the developer sets `subagents.inline_agents` to `{"type": "disabled"}`. With dynamic workflows on, as they also are by default, the same must be done under `workflows`, with workers listed in `workflows.predefined_agents`.